**Addressing a misconception versus repeating the right answer**

Stating a correct fact again is different from dealing with the confusion that leads people to get it wrong. A teacher who knows a subject thoroughly can tell the two apart. The teacher picks a widespread misconception in that subject, asks Claude to clear it up, and judges which of the two the answer does. In Claude Academy's course AI Fluency for K-12 Educators, this is how the "Testing the edges" exercise checks reasoning.